Noor runs a web service that calls a Claude agent. She wrapped the call in `except Exception`, which also swallows typos in her own code, and she wants to catch only failures that come from the SDK.

The Python Agent SDK defines one root for its errors. `ClaudeSDKError` subclasses `Exception` and is the base exception class for all SDK errors, including `CLIConnectionError` (the connection to Claude Code failed) and `ProcessError` (the Claude Code process failed). Catching it handles every SDK error and lets her own bugs surface.

```python
try:
    async for message in query(prompt="Summarize the open tickets"):
        print(message)
except ClaudeSDKError as err:
    print("SDK failure:", err)
```

This fragment belongs inside an `async def` function. More specific `except` clauses go above the `ClaudeSDKError` one.